**Q: I came across an "event server" in the Agent Battle folder of Anthropic's cwc-workshops repo. What is Agent Battle, and what does that server do?**

Agent Battle, in the GitHub repository anthropics/cwc-workshops, is a 45-minute hands-on workshop on Claude Managed Agents. A participant configures an agent, Anthropic's cloud runs it, and the agent drives a local Minecraft bot over MCP. The project is a workshop demo that is not maintained and does not accept contributions.

The event server lives in `agent-battle/event`. It is a single process that supplies everything an event needs: the leaderboard, the web admin panel, the leaderboard API, a Minecraft-wiki MCP server, and the relay that connects each cloud agent to its participant's bot.